**Q: When adding a credential to a Claude Tag Bundle fails, where do I find the actual reason? Several different failures all come back as 400.**

Read `error.details.error_code` in the response body. The Create Bundle Credential endpoint of the beta Claude Tag API, `POST /v1/organizations/claude_tag/bundles/{bundle_id}/credentials`, stores a secret for an outside service on a Bundle, and it reports each of its specific failures as a code in that field. Since several codes share one HTTP status, the status alone won't separate them: `credential_limit_exceeded` and `credential_host_not_allowed` are both 400, and `credential_already_exists` and `credential_host_in_use` are both 409. The endpoint can also return the general HTTP errors of the Claude API, so your error handling should cover those in addition to the endpoint's specific codes.